`name` and `display_color` are optional body parameters of the Claude API's Update Workspace endpoint (`POST /v1/organizations/workspaces/{workspace_id}`). The first sets the Workspace's name, with a minimum of 1 character and a maximum of 255. The second is the hex color code that represents the Workspace in the Anthropic Console; it has a maximum length of 7 and must match the pattern `^#[0-9A-Fa-f]{6}$`.

```json
{
  "display_color": "#6C5BB9",
  "name": "Workspace Name"
}
```